**Reading "Connected" and "Connection failed" for a CMEK key**

To learn whether a newly added Azure Key Vault key passes its check on Claude Platform, look for one of two messages in the Claude Console. **Connected** means success, and **Connection failed** means that the customer-managed encryption key (CMEK) needs troubleshooting; a missing organization tag is one cause of failed verification. Both results come from going to the **Encryption keys** list and clicking **Verify** beside the key.